**Q: I saw something called performance-report in the Marketing plugin from Anthropic's knowledge-work-plugins repo. What does it actually produce, and when would I reach for it?**

It is a skill that has Claude build a marketing performance report. The report brings together key metrics, trend analysis, wins and misses, and optimization recommendations ranked by priority. The skill's description names three situations for it: when you are wrapping up a campaign, when you are preparing weekly, monthly or quarterly channel summaries for stakeholders, and when you need raw data translated into an executive summary with priorities for the next period. The Marketing plugin that contains it is designed primarily for Cowork, Anthropic's agentic desktop application, and also works in Claude Code.